**"Analyze campaign performance"**

"Analyze campaign performance" is an example task for Claude on Claude Academy. It has two stages. Claude first analyzes campaign performance data to identify the best and worst performing channels. It then gives specific recommendations for reallocating budget in the next quarter. The result therefore includes advice on spending as well as a reading of channel results.